**What does the customer see when quote-build prices from text specs alone?**

For such a line, which the Claude for Manufacturing plugin's quote-build skill calls path A, the customer document stays inside the `=== CUSTOMER QUOTE — SENDABLE ===` block. Its title is **Budgetary estimate**, not quotation. The assumptions carry this wording, in customer terms: "This is a budgetary estimate based on the written specifications you provided, for planning only. It is not an offer; we will send a firm quotation on receipt of a released drawing." The estimator's internal sheet flags the same price as a rough order of magnitude in its own, different words.